When an email thread is shared with a team, Claude can add to the discussion by posting a team chat comment on that thread. This collaboration feature sits beside others for reading, drafting and triaging mail. It comes with Spark, the Claude marketplace plugin that connects Claude to the Spark app on macOS or Windows and through it to the user's inbox.